Claude connectors, which give Claude access to tools such as Google Drive, Slack, Salesforce and GitHub, follow a three-gate access model in an organization. First, an admin enables the connector org-wide. Second, the user's role has to include it. Third, each user links their own account, a step that does not apply when the organization sets up managed authorization through its identity provider. Turning a connector on does not open up everyone's data, because Claude can only reach what falls within the existing permissions of the user it is working for.